**Session retention keys and deletions by users (Claude Desktop on 3P)**

`chatSessionRetentionDays`, `taskSessionRetentionDays`, and `codeSessionRetentionDays` control when Claude Desktop on third-party (3P) deletes idle sessions automatically. An administrator can change them to keep some users' sessions, for example under a legal hold, but the change doesn't block deletions by those users. They can still delete their own sessions, for example from the sidebar. In the **Storage** window, they can also delete inactive chats and tasks and remove the Git worktrees of Code sessions, including uncommitted changes and files that Git ignores.